Having already moved one product from Claude Fable 5 to Claude Fable 5.2, a developer at a verified organization hopes to reuse those notes for a firmware-audit agent going from Claude Mythos 5 to Claude Mythos 5.2. Four breaking changes carry over as written:

1. Forcing a tool with `tool_choice` `any` or `tool` returns a 400 error. Use `auto` with an explicit instruction.
2. Editing earlier turns invalidates `thinking` blocks, so code that builds its own `messages` array keeps the history append-only.
3. `computer_20251124` returns a 400 error everywhere except Amazon Bedrock. Declare `computer_toolset_20260801` and update the agent loop.
4. With the beta advisor tool, a Claude Mythos 5.2 executor (the main model) needs `claude-mythos-5-2` or `claude-fable-5-2` as its advisor.

Access to Claude Mythos 5.2 should be confirmed before the model ID changes.